**Someone told me a Y Combinator partner said 95% of a YC startup's product is built by AI. Is that a real quote?**

It is, as quoted in Anthropic's guide "The Founder's Playbook: Building an AI-Native Startup." The speaker is Jared Friedman, a partner at Y Combinator (YC), who says that today's YC startups build their codebases with AI-generated code. His words in the Playbook are: "A year ago, they would have built their product from scratch—but now 95% of it is built by an AI." The 95% figure is Friedman's statement about YC startups. Anthropic uses it as a case in point for its own claim that agentic coding compresses what used to take a team of engineers into work a founder can ship themselves.